**What a Claude Code `Tool(param:value)` rule can name**

A `Tool(param:value)` rule, used as a deny or ask rule in Claude Code, must name a direct field of the tool's input, such as `model` on the Agent tool. Fields nested inside an object or array can't be named. On a built-in tool, the parameter can be matched only when its value is a string, number, or Boolean. Each rule names a single parameter, so gating on both `model` and `isolation` takes two rules: `Agent(model:opus)` and `Agent(isolation:worktree)`.